# Years of sessions and an impatient deploy step

Sheet-music transcription agents have filled a publisher's database with tens of gigabytes of history. The team runs self-hosted Claude Managed Agents on Kubernetes and worries that the deploy tool will give up before the schema change finishes.

For a database larger than a few gigabytes, add `--timeout 30m` to the server chart upgrade so that Helm waits for the migration. Run it from the new archive's top directory:

```bash
helm upgrade cma-server kubernetes/server/chart --namespace cma-server -f cma-server-values.yaml --wait --timeout 30m
```

`cma-server-values.yaml` is the server values file copied into that directory during preparation.

One exception applies to deployments that use autoscaling. There, the usual `helm upgrade` doesn't start servers that were stopped for the maintenance window, and the two separate steps for autoscaled servers bring them up.